Ines runs a small web agency and starts her Claude Code sessions with an extra house rule on the command line. She wondered whether Claude Code reassembles those instructions for every message she sends, or only once.

By default it happens once. The system prompt is the standing set of instructions Claude receives ahead of the conversation. Claude Code builds it on the conversation's first request, applies the text from any system prompt flags, and records the result in the session.

```bash
claude --append-system-prompt "Always use TypeScript"
```

With this launch, the recorded prompt is Claude Code's default plus her TypeScript rule, and later requests reuse it until the conversation is compacted. Text from `--system-prompt`, `--system-prompt-file` or `--append-system-prompt-file` is captured the same way. Bare mode outside cloud sessions is an exception, with recording off unless she passes `--system-prompt-snapshot on`. Before v2.1.265, a system prompt flag also turned recording off without that option.